**The return type of `client.Organization.APIKeys.List` (Go)**

`client.Organization.APIKeys.List` in the Anthropic Go SDK (anthropic-sdk-go) returns `*pagination.Page[anthropic.APIKey]`. That is the `Page` pagination type, and it differs from what several neighboring methods use. The List methods for skill versions, user profiles, external keys and federation issuers all return the other generic type, `*pagination.PageCursor[...]`, with their own item type between the brackets.

```go
// keys has type *pagination.Page[anthropic.APIKey]
keys, err := client.Organization.APIKeys.List(ctx, apiKeyQuery)

// externalKeys has type *pagination.PageCursor[anthropic.ExternalKey]
externalKeys, err := client.Organization.ExternalKeys.List(ctx, externalKeyQuery)
```

Here `apiKeyQuery` is an `anthropic.OrganizationAPIKeyListParams` and `externalKeyQuery` is an `anthropic.OrganizationExternalKeyListParams`.